The code execution tool in the Claude API responds to how a prompt is worded. A supported model such as `claude-opus-5-6` runs code when a request explicitly says to "run," "compute," or "execute." For a borderline request, where Claude could answer either way, the developer should ask for code outright, for example with "run code to verify this."

```python
client = anthropic.Anthropic()

response = client.messages.create(
    model="claude-opus-5-6",
    max_tokens=4096,
    messages=[{"role": "user", "content": "Is 9973 prime? Run code to verify this."}],
    tools=[{"type": "code_execution_20250825", "name": "code_execution"}],
)
```